# Where to change what: Claude Code settings in JetBrains IDEs

Three places hold the settings for Claude Code in a JetBrains IDE. Start from your goal to pick the right one.

**Go to the plugin settings (Settings → Tools → Claude Code [Beta]) when the question is how Claude gets launched.** The **Claude command** field holds the command that runs Claude, for instance `claude`, `/usr/local/bin/claude` or `npx @anthropic-ai/claude-code`. A "Cannot launch Claude Code" notification means `claude` is missing from your PATH; if it is installed where the IDE can't find it, enter its full path here. On WSL, use this value and swap `Ubuntu` for your distribution's name:

```text
wsl -d Ubuntu -- bash -lic "claude"
```

This page also has the macOS-only option **Enable using Option+Enter for multi-line prompts**, which needs a terminal restart.

**Go to the IDE's terminal settings (Settings → Tools → Terminal) when keys misbehave.** If ESC fails to interrupt Claude Code, either uncheck "Move focus to the editor with Escape" or click "Configure terminal keybindings" and delete the "Switch focus to Editor" shortcut, then apply. If the Option key on macOS is captured unexpectedly, clear **Use Option as Meta key** here and also turn off the Option+Enter option in the plugin settings.

**Use `/config` inside Claude Code to choose where diffs appear.** **Diff tool** (the `diffTool` setting) accepts `auto` for the IDE's diff viewer or `terminal` for the terminal. It is visible only with an IDE connection, made by running `claude` in the JetBrains terminal or `/ide` from an external terminal.